An IT coordinator at a logistics firm gets a message from a colleague, who has heard that Claude can work on websites without using Chrome and cannot tell whether their company account has that ability. The feature is Cowork's built-in browser, and the answer depends on the app and the plan. The browser is in the Claude desktop app, so that is where the colleague should look. When Anthropic announced it, the browser was rolling out to the Pro, Max, Ultra and Team plans. Enterprise works differently: there, admins turn the browser on for their organization. If the firm is on Enterprise, the coordinator's next step is to ask an admin to turn it on. If it is on Team, the plan was among those named in the rollout.